# Glossary: create, delete and archive for Managed Agents in Terraform

These terms describe how the Anthropic Terraform provider treats Claude Managed Agents resources.

**Managed Agents resources.** The durable parts of a Managed Agents setup: agents, environments, vaults, vault credentials, skills, memory stores, memories and scheduled deployments. Each is created one time and stays available from session to session.

**Acting workspace.** The workspace that the provider acts in. Every Managed Agents resource in the configuration is set up there.

**Delete.** What `terraform destroy` does to most of these types. `anthropic_beta_environment`, `anthropic_beta_vault` and `anthropic_beta_vault_credential` are deleted, and so is the document behind an `anthropic_beta_memory`.

**Conditional delete.** The rule for `anthropic_beta_memory_store`: destroy deletes the store, with an exception for a store that is archived.

**Delete with versions.** The rule for `anthropic_skill`. The skill goes, and all of its versions go with it, not only the latest.

**Permanent archive.** What destroy does to two of these types, `anthropic_beta_agent` and `anthropic_beta_deployment`. For a deployment, being archived ends its schedule.

**Cascading archive.** The effect of destroying an agent on its deployments: they are archived together with it. A deployment survives only if you move it to a new agent before the old agent is destroyed.

**Deletion protection.** A safeguard that some of the provider's resources have, switched on by default. While it's on, `terraform destroy` ends in an error and none of the deleting or archiving described here happens to that resource.

**`beta_` type.** A resource type that calls a beta API. Among the eight types named here, only `anthropic_skill` lacks the prefix.